To learn who is actually winning grants, a user of Claude can turn to a body of 7 million federal award records, according to a listing in the Claude marketplace. The figure and the purpose are both the listing's own claims. Analysis of those records is offered by Granted, a grant discovery plugin that can be added to Claude.